Basic RAG is the first level of the Claude Cookbook guide on Retrieval Augmented Generation, published July 2, 2024. This starting system rests on two components: an in-memory vector database and embeddings from Voyage AI. The Claude Documentation is its knowledge base, and the guide later measures its improved techniques against this basic pipeline.